**I call `$.ui.open` in my Claude Code mod and none of my content appears. Isn't that call supposed to draw the pane?**

It isn't. `$.ui.open` only lets Claude Code know that the pane exists. Claude Code then fires the `ui.render` event to ask your mod what belongs inside, so the content has to come from a hook on that event. Add both hooks inside `register(on)`:

```javascript
on('command.run', { command: 'hello-tabs' }, async ($) => {
  await $.ui.open({ id: 'hello-tabs', title: 'Hello tabs' })
  return {}
})

on('ui.render', { component: 'Pane' }, async ($, e, next) => {
  if (e.requestId !== 'hello-tabs') return next(e)
  const { Box, Text } = $.ui.resolve(e)
  return Box({ children: [Text({ children: ['Pane content'] })] })
})
```

The first hook announces the pane and the second fills it.